An administrator who records an attestation for a security control that had none produces a Claude Compliance API activity marked `attested`, and one who removes an attestation produces an activity marked `cleared`. Three other values, `changed`, `lapsed` and `renewed`, cover the remaining events. A sixth value, `unspecified`, exists in the list but never appears on a recorded activity. These values belong to the `action` field of `org_security_control_attestation_updated`, returned by `GET /v1/compliance/activities`.